Four agent servers sit behind a ferry operator's timetable assistant, and they were installed months apart. The developer's plan for tonight is one shared configuration change that stops them from recording which conversation produced each model reply, with software upgrades left for next quarter.

That order would leave the older machines down. In self-hosted Claude Managed Agents, the change is setting `store.model_request_retention_days` to `0`, and an earlier release of the server fails to start with it. The steps go in this sequence:

1. Upgrade all four servers to the latest release.
2. Set `store.model_request_retention_days` to `0`.
3. Restart the servers.

The existing records are then permanently deleted from the database, usually within 2 hours of the last restart, although backups keep their copies. From that point, the server can't find the session behind a reply.